Porting an admin tool from PHP to C#, a ferry operator's developer copies the old field name for the Slack assistant's add-ons and tacks on a `changed_by` note. Both choices need fixing.

The tool calls the Claude Tag API (beta, Claude Enterprise organizations only), where add-ons are plugins held by a Bundle, a package of instructions and access attached to Slack channels or workspaces. A Bundle's plugins live in one field whose spelling depends on the language:

| Where | Name |
| --- | --- |
| JSON body | `plugin_ids` |
| Java | `pluginIds` |
| C# | `PluginIds` |
| PHP | `pluginIDs` |
| Go | `PluginIDs` |

In C#, then, `pluginIDs` becomes `PluginIds`. The note has to go too: Update Bundle Plugins accepts no field besides the plugin list and answers anything extra with `400`. The tool can record who made the change in its own log.